Claude Haiku 4.5 gets compaction (beta summarizing of conversation history) through a single route, Managed Agents. That applies on the Claude API, Claude Platform on AWS and Claude Models on Google Cloud (Anthropic managed). Messages API threshold compaction does not cover this model. On each of those three platforms, the Managed Agents lineup equals the Messages API lineup with Claude Haiku 4.5 added.